**Is `new TracerProvider(...)` enough to start tracing Claude calls?**

*I construct a `TracerProvider` at the top of my PHP worker and then call Claude with a plain `new Client()`. Did I miss a step?*

You still have to register it, and the registration must happen before the first Anthropic PHP SDK call that should be traced. To register globally, build a chain on `Sdk::builder()`, from the class `OpenTelemetry\SDK\Sdk`, and finish it with `buildAndRegisterGlobal()`:

```php
use Anthropic\Client;
use OpenTelemetry\API\Trace\Propagation\TraceContextPropagator;
use OpenTelemetry\SDK\Sdk;

Sdk::builder()
    ->setTracerProvider($tracerProvider)
    ->setPropagator(TraceContextPropagator::getInstance())
    ->buildAndRegisterGlobal();

$client = new Client();
```

Place this block ahead of the worker's loop, so that every Claude API call you want traced comes after it. The `setPropagator` line is there because OpenTelemetry for PHP registers no propagator when it is built in code.